Running many test tasks through the same prompt for Claude calls for a template with one slot that changes from entry to entry. A Python f-string does this: a fixed instruction line comes first, and the task text from the current dataset entry replaces `{task}`.

```python
prompt = f"""
Please provide a solution to the following task:
{task}
"""
```

Claude Academy's "Claude with Google Cloud's Vertex AI" course labels this initial template Prompt v1 and uses it as the starting point for evaluating a prompt that writes AWS-specific code.